**Getting signed Sentry deliveries to a local server**

Every webhook delivery from a Sentry internal integration is signed with that integration's Client Secret. A local host on port 3000 is reached through a tunnel, whose address becomes the webhook URL. The integration is made in Sentry at Settings > Developer Settings and must be subscribed to the `issue` resource. In the sentry-autofix quickstart from anthropics/claude-quickstarts, where Claude Managed Agents sessions fix the delivered issues, the Client Secret is copied into the `SENTRY_CLIENT_SECRET` variable.